**Q: Which Claude model did Triple Whale pick for its agents, and why?**

A: Triple Whale chose Claude 3.7 Sonnet as its default agent model. According to Anthropic's case study on the ecommerce company, the decision followed extensive testing, and the deciding factor was the model's ability to maintain context and accuracy when working with large, complex numerical datasets. Accuracy carries particular weight for Triple Whale because of what its customers do with the output. Brands rely on these metrics for critical business decisions about marketing spend, inventory management and growth strategies.